A regulatory affairs associate has reviewed and edited the `clinical-trial-protocol-skill` ZIP file and is ready to upload it to Claude.ai. She looks for skills and an Add option, finds neither, and suspects the download is broken.

The first thing to check is a setting. When an individual Claude user doesn't see skills or Add while trying to upload a skill such as the Clinical Trial Protocol Draft Generation demo skill, they should search Settings for "Code execution" and make sure it is turned on. If she is on a Team or Enterprise plan, she should contact her team admin. Once skills and Add are visible, she opens skills in Claude, selects Add, chooses the upload option and picks the skill zip file.